# Security note: loopback redirects, public clients, and access scope in Claude connectors

An authorization server for a remote MCP server used in Claude has several security duties that follow from how Claude acts as an OAuth client.

**Loopback redirects and the consent screen.** Claude Code is a native client, so it uses an RFC 8252 loopback redirect such as `http://localhost:3118/callback`. Its port is ephemeral and differs from session to session, which is why the server must allow any port. Loopback addresses carry a risk, however: any local process can bind a port and claim to be the client. The MCP authorization spec requires the consent screen to display the redirect URI's hostname clearly. It also recommends an extra warning when loopback addresses are the only registered redirect URIs. Showing the hostname is mandatory under the spec, and the added warning is a recommendation.

**Refresh tokens.** Claude is registered as a public client under Dynamic Client Registration (DCR), and normally under a Client ID Metadata Document (CIMD) too. For public clients, OAuth 2.1 requires that refresh tokens be rotated or sender-constrained, and the MCP authorization spec adopts that rule. Rotate refresh tokens for these connections. When you do, the replacement token has to be in the very response that invalidates its predecessor.

**Per-user access.** Separating enterprise customers doesn't call for one OAuth application each. They connect through the application everyone else uses, except when your listing asks for credentials at connection time. Decide what each user can reach with your service's own per-user permissions instead of a per-tenant OAuth app.